**Getting at-least-once delivery from the activity feed**

An activity in Claude's Compliance API does not show up in queries the instant it happens; ingestion is asynchronous and takes a short while. For a client that walks `GET /v1/compliance/activities` oldest-first and advances a cursor, any record that lands late with an earlier timestamp gets passed over. The remedy is to re-poll a stretch of recent time now and then, bounded with `created_at.gte`, and to deduplicate on `id`. Following `after_id` under `order=asc` alone does not catch those records.